Some organizations want nearly all workspaces exporting spans to an OpenTelemetry collector, with a few named exceptions. A Claude API telemetry destination (beta) supports this by keeping a list of the workspaces to leave out. Because coverage is the default, a workspace created later gets exported until it is added to those exceptions. The setting that produces this behavior is `"exclude"` as the value of `workspaces.type`.